A student in an evening programming course wants to try building an agent over the weekend. She has an Anthropic API key, but no database, no accounts with other services and no patience for a day of setup.

Anthropic's claude-cookbooks repository on GitHub was arranged with this in mind. Its tutorials for Claude Managed Agents, Anthropic's hosted runtime for stateful, tool-using agents, read their inputs from the directory `managed_agents/example_data/`. These inputs are small and self-contained, and they are checked in to the repository alongside the notebooks.

According to the directory's overview, the files are checked in so that a reader can run the cookbook end to end without standing up a database, signing up for an API, or wiring up credentials beyond `ANTHROPIC_API_KEY`. The student clones the repository, supplies that one key and starts a notebook.